A freelance developer is building an assistant for a candle maker whose online store platform already exposes its catalog, cart and checkout to AI tools. She needs to decide where to plug that in without letting writes go unchecked.

In Claude Commerce Agents (anthropics/commerce-agents), a commerce platform's own MCP server for catalog, cart or checkout is called from a backend method, server-side. Her implementation of the backend interface makes the call to the platform's server.

On Managed Agents, the hosted way to run the agent, the manifest mounts the platform's MCP server beside the role's server, which is the storefront MCP server for the shopping agent or the merchant MCP server for the merchant agent. The provenance gates stay in front of every write.